In a streamed Messages API response, `advisor_tool_result` shows up whole. The block holds the guidance that the advisor model wrote for the executor model through the Claude API's beta advisor tool, and it is delivered in one `content_block_start` event without any deltas. After it arrives, the executor's output starts streaming again. A `message_delta` event follows, carrying a refreshed `usage.iterations` array that includes the advisor's token counts.